`errors="replace"` is an argument to Python's `open` that makes invalid Unicode get written as `?`. It belongs in the write step of a `str_replace` handler for the Claude API's text editor tool (`str_replace_based_edit_tool`), because an error at that step would leave the file empty. In the snippet, `content` is the file's current text, and `old_text` and `new_text` are the strings being swapped.

```python
new_content = content.replace(old_text, new_text)
# Write ? for invalid Unicode, since an error here would leave the file empty
with open(file_path, "w", encoding="utf-8", errors="replace") as f:
    f.write(new_content)
```